**Replacing a conversation with its summary**

To swap a conversation's messages for a summary in the beta Messages API, make a dedicated request whose only output is a summary block. Such a response ends with `stop_reason` `"compaction"` and contains a lone `compaction` block. Put that block at the start of `messages` on subsequent calls and drop the messages it covers. The body parameter that triggers this is `compaction`; a request using it must not also set `context_management`.

```json
{
  "messages": [{"role": "user", "content": "Hello there."}],
  "compaction": {"type": "summarize"}
}
```